# Decision guide: is Receipts the plugin you need?

Receipts is an Anthropic plugin for Claude Code that reports on a user's own session transcripts. Three questions settle whether it fits.

**1. Do you want to lower the cost of usage, or explain it?**
If the aim is cheaper usage, install `session-report`. It reads the same transcripts to answer "where am I wasting tokens", examines cache hit rates and expensive prompts, and hands over a list of optimizations. If the aim is to explain why the usage was worth paying for, install `receipts`. It answers "was this worth it" by showing what shipped, in which projects, against what spend.

**2. Do you need a dollar figure?**
Receipts will not give one. Its report also leaves out "hours saved" and any breakdown of spend by activity, which its README regards as guesses dressed up as measurements.

**3. Do you know what the model will see?**
The model receives only a small summary made of your name from `git config`, aggregate counts and project names. Code, conversation content, and the names of tools or MCP servers are not sent, so the list of services you have connected never leaves your machine.

When Receipts is the fit, one command installs it from the `claude-plugins-official` marketplace:

```
/plugin install receipts@claude-plugins-official
```